**One bucket, one customer's data**

You want the bucket that Example Co holds to receive nothing from your other customers. With Enterprise Frontier Safeguards (EFS) on Claude Platform, a bucket connected with no customer attached can receive other customers' data, and the omission can't be repaired by adding the customer later. The setting that ties the bucket to Example Co is its user profile. Pick it in the Claude Console while connecting the bucket, or pass `user_profile_id` when you register the bucket through the Admin API.